From teams of five to teams of fifteen: that is how the scope of many engineering managers has grown, while the quality of leadership and results they must deliver has stayed the same. The cause given is macroeconomic belt-tightening at companies, which hit middle management in product engineering particularly hard. This account comes from LaunchNotes COO Jake Brereton, quoted in Anthropic's case study on LaunchNotes and its Graph product.